Gareth, a Windows administrator, pushes his company's first Claude Code policy to the registry. An hour later, a long-running internal app still resolves its settings as if no policy existed, although he remembers a wait of about half an hour.

The app calls `resolveSettings()` from the Claude Agent SDK for TypeScript. Version 0.3.328 changed how often that function re-reads registry policy on Windows while none is set: the interval became every 6 hours, where it had been 30 minutes.

The longer interval applies on Windows and to the period in which no registry policy is set, which was the state of Gareth's machines before his rollout. For apps on 0.3.328 or later, he allows up to 6 hours for the next re-read before treating the delay as a fault.